The aha moment with Claude arrives faster when it can reach the tools employees already use, so connectors should be switched on early. Users also do better when steered toward high-value use cases, and when their team has a champion able to demo, troubleshoot and evangelize. Leaders need to stay visibly behind the effort long after the kickoff email. Policies for approving connectors, creating skills and granting access should exist from Day 1. These are the five rollout principles that Claude Academy's playbook ties to fast and deep value.